"Wrong Language" appears among the common live transcription issues in the Zoom plugin's guide for the Zoom Video SDK on Windows, with the cause given as the spoken language not being set correctly. The fix loops over `GetAvailableLanguages()` on the example's `TranscriptionManager`, matches the wanted language ID with `wcscmp`, and passes the match to `SetSpokenLanguage`. The guide's code selects English, `en`:

```cpp
auto languages = manager->GetAvailableLanguages();
for (auto lang : languages) {
    if (wcscmp(lang->getLTTLanguageID(), L"en") == 0) {
        manager->SetSpokenLanguage(lang);
        break;
    }
}
```